`cma-with-repositories` is the script that clones a session's repositories in self-hosted Claude Managed Agents. If you build your own sandbox image, the image should run it before the worker, the process that runs tools such as `bash`. Check this when a repository is missing from the sandbox and the session shows no error. A clone that fails produces a `session.error` event, so look for that event first and fix the cause that it names.